**Did Vulcan Technologies ever bring on someone technical, and if so, who?**

Vulcan hired Christopher Minge as CTO after co-founders Tanner Jones and Aleksander Mekhanik had built their first prototype, the one for Virginia's governor's office. Minge had worked at Google on Gemini and Waymo, while neither co-founder had a traditional engineering background. His arrival made Vulcan, a YC startup focused on regulatory complexity, a team of three. According to Anthropic's November 2025 article on YC startups, the trio's velocity multiplied again once Claude Code launched.